`inferenceGatewayAutoModeServerChecks`, labeled **Server-side Auto mode checks**, is a boolean configuration key of Claude Desktop on third-party (3P) when the app uses an LLM gateway as its inference provider. Available since version 4.16336.0, it sends session details so that your provider checks risky actions. The key is deprecated for Auto mode: the off value will cover only shell commands outside Auto mode.